**Unclaimed API credits on a Max or Team plan**

Rafael is a freelance data analyst who subscribes to Claude Max. He wants to prototype a script that summarizes survey responses, and a colleague mentioned that his subscription might already cover some programmatic use each month. He hasn't done anything to collect it.

His colleague is right. Claude Max and Claude Team plans include monthly credits for the Claude API. The credits have to be claimed, and the way to claim them is to link a Claude Console organization to the plan. The Claude Console is where an account for accessing the Claude API lives.

Rafael signs in to the Claude Console with the same email he uses for his Claude account, as Anthropic recommends, and links a Console organization to his Max plan. His Claude account and Console account remain two independent accounts.